**When Claude opens a link in the iOS Simulator, does the whole URL end up in our telemetry, query string included?**

Not on the simulator action event. For `open_url` calls, Claude Code's `claude_code.host.mobile_simulator.action` OpenTelemetry event (v2.1.213 or later) adds `sdk_host.url` and `sdk_host.url_scheme`, and Claude Desktop redacts the URL. It strips any user name and password, and it substitutes `redacted` for query values and for the fragment. The host and path stay, and query parameter names can stay too. When the URL is a `file:` URL or has no host, Claude Desktop sends only the scheme.

One caveat applies: if you set `OTEL_LOG_TOOL_DETAILS` to `1`, the separate tool result event includes the tool's arguments, and those include unredacted URLs.